A pre-connection review of a remote MCP server covers two subjects: the server's security practices and its terms. A remote MCP server is a third-party service that Claude reaches through the Anthropic MCP connector API, and a developer should carry out this review for each one before connecting. The connection should go ahead only when the server is one the developer trusts.